The `/workspace` volume of a session on a self-hosted Claude Managed Agents server holds the session's files, and there are two ways to get a copy out. One is to copy the files from the session's container or pod while it is running. The other is to mount the volume in read-only mode and copy from that mount.